To read a Zoom Meeting scope such as `meeting:write:meeting:admin`, split it at the colons. Here `meeting` is the prefix, `write` is the action, the second `meeting` is the resource, and `:admin` is an optional suffix. The other actions are `read`, `update` and `delete`, and the other suffix is `:master`. Creating a meeting is also listed under `meeting:write:meeting` and `meeting:write:meeting:master`. This prefix, action, resource and suffix layout is the naming pattern of the Zoom Meeting tables in the granular OAuth scopes reference of the Zoom plugin for Claude.